A route named `docs` on a Claude Enterprise MCP tunnel with the domain `abc123.tunnel.anthropic.com` has the hostname `docs.abc123.tunnel.anthropic.com`. A proxy certificate that you issue yourself either names every such route hostname or names the wildcard `*.<your-tunnel-domain>`. Read the domain from the tunnel's page. The issuer must be the tunnel's root certificate authority (CA) itself, and all the server certificate requirements apply. The files that result are `tls.crt` and `tls.key`, used in the "Your own server certificate" option.